When an earlier process leaves a task unfinished, the Claude Agent SDK for TypeScript closes that task with a message, and an app can tell this case apart. Since release 0.3.337 the closing message includes `reason: "unfinished_at_resume"` and a `task_type` field. The message that holds both additions is `task_notification`.